What can an Enterprise Admin API key that has only `write:members` do with Claude Enterprise invitations? It can create the plain kind through the Admin API: `role: "user"`, with no groups attached. Two changes take the request beyond that key's reach. One is switching to `managed`, the only other role that `POST /v1/organizations/invites` allows. The other is sending a non-empty `rbac_group_ids` list of groups. In either case, the key also needs the `write:rbac_groups` scope.